**Q: Since the outline is marked work product, I can forward it to our expert and the client without thinking twice, can't I?**

Not according to the privilege notice that the `/deposition-prep` skill (litigation-legal plugin, Anthropic's claude-for-legal repository) puts in each outline. The notice says the outline is built from case materials and work product and inherits their protection status. It directs you to keep the document in the privileged-materials folder and mark it appropriately. Any decision to share it with co-counsel, the client or experts should be made deliberately, because, in the notice's words, "distribution outside the privilege circle can waive protection."